Priya has subscribed to a participant's video in her Windows meeting bot, and her callback now fires for every frame. It hands her a pointer, and she needs to know how to get the picture's size and its bytes out of it.

In the Zoom Windows Meeting SDK, each raw frame is a `YUVRawDataI420*` object holding YUV420 (I420) video, which keeps brightness and color in separate planes. The raw video capture guide in the Zoom plugin for Claude reads it like this:

```cpp
void ProcessFrame(YUVRawDataI420* data) {
    int width = data->GetStreamWidth();    // e.g., 1920
    int height = data->GetStreamHeight();  // e.g., 1080

    const char* yBuffer = data->GetYBuffer();  // Brightness
    const char* uBuffer = data->GetUBuffer();  // Blue-difference
    const char* vBuffer = data->GetVBuffer();  // Red-difference
}
```

`GetStreamWidth()` and `GetStreamHeight()` supply the dimensions. Each plane has its own getter: `GetYBuffer()` for brightness, `GetUBuffer()` for blue-difference color and `GetVBuffer()` for red-difference color. With the width and height, Priya can compute how many bytes to read from each pointer.